When chat and Cowork come together in one Claude experience, that combination is called unified Claude. An Enterprise admin who is asked to prepare the organization for having Cowork and chat in a single experience is being asked about the move to unified Claude. Claude Academy describes that move in four stages, beginning with understanding what changes for members and ending with a rollout to everyone.